An agent on Claude Managed Agents can get outside tools in two ways. For a tool that the client runs itself, the agent lists an entry of type `custom`:

```jsonc
{"type": "custom", "name": "get_weather", "description": "...",
 "input_schema": {"type": "object", "properties": {...}, "required": [...]}}
```

For tools hosted on an MCP server, the server goes into `mcp_servers` with `"type": "url"`, a `name` and a `url`. Its tools become available through an entry whose `mcp_server_name` matches that name, and unless configured otherwise they follow `always_ask`. That entry's type is `mcp_toolset`.